**`items.initial_events.user_message.content`**

`items.initial_events.user_message.content` is a read-only array of content blocks for the user message, returned by the `anthropic_beta_deployments` data source in the Anthropic Terraform provider. The user message is one of the initial events, which are sent to each session immediately after creation. Three block types are nested under `content`: `document`, `image` and `text`.

```text
items.initial_events.user_message.content.document
items.initial_events.user_message.content.image
items.initial_events.user_message.content.text
```